For a monthly changelog, an aquarium's web developer needs the dates on which the exhibit-guide agent was revised. A two-column history is all the report uses, and full records would bury it.

Managed Agents keeps versions of an agent, and the `ant` CLI lists them with `ant beta:agents:versions list`, given the agent's ID through `--agent-id`:

```sh
FIRST=$(ant beta:agents list --transform id -r --max-items 1)
ant beta:agents:versions list --agent-id "$FIRST" --transform '{version,created_at}' --format jsonl
```

The first line stores one agent ID in `FIRST`; with several agents, the developer supplies the ID of the one in question. In the second line, the GJSON path `{version,created_at}` trims each record to those two fields, and `--format jsonl` prints one JSON object per line. The `beta:` prefix makes `ant` set the right `anthropic-beta` header automatically.